**Cheat sheet: `ant` profile commands, sorted by what they change**

A profile in `ant`, the Claude API's command-line tool, is a named set of settings and login tokens. Anyone working in several Claude Platform workspaces keeps one profile for each.

*Commands that create a profile and sign it in*

```sh
ant auth login --profile research
ant auth login --profile research --workspace-id wrkspc_01...
```

Either line creates `research` if it is missing. The first opens a browser picker for the organization and workspace. The second attaches the profile straight to the given workspace, so no picker appears. A login that names a profile also makes it the active one.

*Commands that choose a profile*

```sh
ant profile activate research              # default from now on
ant --profile research models list         # this command only
ANTHROPIC_PROFILE=research ant models list # this command only
```

Use `activate` when you are moving to a workspace for a while, and a one-off form for a quick look that leaves the default alone. An exported `ANTHROPIC_API_KEY` or `ANTHROPIC_AUTH_TOKEN` overrides all three; from `ant` 2.17.0, the `--profile` form is exempt.

*Command that only looks*

```sh
ant profile list
```

It shows the profiles that exist and marks the active one with `*`.

*Command that edits settings*

```sh
ant profile set workspace_id wrkspc_01... --profile research
```

The pattern is `ant profile set <key> <value> --profile <name>`, with config keys such as `workspace_id`, `base_url` and `organization_id`. The profile has to exist already, because `profile set` never makes one. Tokens issued before the edit keep their old target until you log in again under that profile.